**Q: We already have a three-section job post on file. What happens when job-post-builder's own template has more sections than ours?**

Claude is meant to ask before adding anything. The `gotchas.md` file for job-post-builder, a skill in Anthropic's small-business plugin, gives as its bad example turning a user's 3-section post into a 7-section post based on the reference `job-post-structure.md` without asking. The instruction is to map the existing format against that reference, identify the missing sections, and put one question to the user. The file words it like this: "Your existing JD has X and Y — want me to add Z, or keep your current format?"